If a Claude 4.6 model overreacts to a prompt inherited from an older integration, check whether that prompt urges extra thoroughness or aggressive tool use. Because Claude 4.6 models act more proactively than their predecessors, encouragement that was once necessary can now cause overtriggering. The fix is to scale those instructions back, a migration step known as tuning anti-laziness prompting.